A travel-booking company already has zero data retention (ZDR) for its main Claude API organization. To launch a new itinerary planner, a developer creates a second organization under the same account and assumes the arrangement carries over.

It does not. ZDR is enabled for each organization individually, and sharing an account with a ZDR organization does not extend it automatically. This holds on the Claude API, on Claude Platform on AWS, and on Claude Models on Google Cloud (Anthropic managed).

The Anthropic account team must enable ZDR for every new organization. If the company wants the planner handled the same way as its main product, the developer should ask the account team to enable ZDR on the second organization and wait for that before sending traffic. The same request is needed again for any organization created later.